**Update Environment on Google Cloud (Anthropic managed)**

On Google Cloud (Anthropic managed), the Claude API's beta Update Environment method is called at `claude.googleapis.com`, with the project, the location `global` and the workspace ID in the path before `/invoke/v1/environments/$ENVIRONMENT_ID`. Authentication uses a bearer token printed by `gcloud`, and the request carries the version and beta headers shown here.

```bash
curl https://claude.googleapis.com/v1/projects/$ANTHROPIC_GOOGLE_CLOUD_PROJECT/locations/global/workspaces/$ANTHROPIC_GOOGLE_CLOUD_WORKSPACE_ID/invoke/v1/environments/$ENVIRONMENT_ID \
    -H 'Content-Type: application/json' \
    -H 'anthropic-version: 2026-10-21' \
    -H 'anthropic-beta: managed-agents-2026-04-01' \
    -H "Authorization: Bearer $(gcloud auth application-default print-access-token)" \
    -d '{
          "description": "Python environment with data-analysis packages."
        }'
```